The shape of the `input` that a custom tool accepts is kept as a JSON schema when a Claude API summary block (compact-2026-09-04 beta) reports the tool by value. That schema, `input_schema`, has `type: "object"` with optional `properties` and `required`, and it appears next to `name`. Everything else is optional: `description`, `strict`, `input_examples`, `defer_loading`, `eager_input_streaming`, `type` ("custom" or null) and `allowed_callers`, whose values are `direct`, `code_execution_20250825`, `code_execution_20260120` and `code_execution_20260521`. This object is the custom tool form of `definition` in a `compaction` block's `tool_definition`.